Before editing a profile in the `ant` CLI for the Claude API, it helps to look at what the profile currently holds. Profiles are the names under which `ant auth login` stores sign-ins. To view the state of one specific profile, name it with the `--profile` flag on the inspection subcommand, `ant profile get`. For a profile called `other-ws`, the full command is shown below.

```bash
ant profile get --profile other-ws
```